The instrument-data-to-allotrope skill in Anthropic's Bio-Research plugin is not limited to the instruments that have a native parser in the allotropy library. Its supported-instruments reference says that data from an unlisted instrument can still be converted, on one condition: the data must contain recognizable measurement fields, such as sample IDs, values, units and timestamps, that map to a technique schema of ASM, the Allotrope format that the skill targets.